Claude in Chrome is Anthropic's product for giving Claude a task inside the Chrome browser. Claude can work across tabs, and the conversation is not confined to the browser: the user can carry it on in the Claude desktop app, the mobile app or the web app. Anthropic described it this way when it made the product generally available on August 26, 2026.